FORMS.md, in the pdf skill of Anthropic's anthropics/skills repository, lists one troubleshooting check per method for when text on a filled non-fillable form is mispositioned. With Approach A (structure extraction), the check is that PDF coordinates from form_structure.json are being used with `pdf_width`/`pdf_height`. With Approach B (visual estimation), it is that the image dimensions match and the coordinates are accurate pixels. With the Hybrid Approach, which mixes the two, it is that the coordinate conversions for visually estimated fields are correct.